Bash permission rules in Claude Code match the literal command string, not the executable that ends up running. A deny rule such as `Bash(rm *)` therefore doesn't block `/bin/rm`, which is the same program written differently, or `find -delete`, which deletes files through another command. To block commands like these, use a `PreToolUse` hook.